**True or false: a self-test on Claude Opus 5**

**"Anything running on AWS needs a prefixed model ID."**
False. Claude Platform on AWS calls Claude Opus 5 by the plain ID `claude-opus-5`, exactly as the Claude API, Microsoft Foundry and both Claude Models on Google Cloud offerings (Google managed and Anthropic managed) do.

**"Amazon Bedrock has a single ID for the model."**
False. There are two, and neither is the plain string. The ID is `anthropic.claude-opus-5` on Amazon Bedrock and `global.anthropic.claude-opus-5` on Amazon Bedrock (bedrock-runtime).

**"Claude Opus 5's reliable knowledge cutoff and training data cutoff fall in the same month."**
True. Both are May 2026. The reliable knowledge cutoff is the date through which a model's knowledge is most extensive and reliable.

**"Claude Fable 5.2 has the latest knowledge cutoff in the current lineup."**
False. Its cutoff is Jun 2026, the same as that of Claude Haiku 5.5. Claude Opus 5.6 and Claude Sonnet 5.6 extend further, to Oct 2026.

**"A million tokens holds the same amount of text on every Claude model."**
False. Claude Opus 4.7 introduced the current tokenizer, on which 1M tokens corresponds to about 555k words. Earlier models fit about 750k words into the same count, so the current tokenizer spends more tokens on the same words.

**"A 200k-token context is roughly 150k words."**
True, as an approximation.